**Beta headers, with message threads as the example**

A beta header is how a Claude Platform request gains access to experimental features and new model capabilities before they become part of the standard API. Message threads show the mechanism at work. The feature, which lets a Messages API client send only new messages while the server briefly keeps the conversation, is in beta, and its header is `message-threads-2026-08-12`. A request adds that header together with the `thread` parameter.